On her first incident shift, Amara clicks the runbook step that should open Claude Code in the affected repository. Nothing happens. She installed Claude Code that morning, started it once to look around, and closed it without typing anything.

The runbook step is a Claude Code deep link, a `claude-cli://` URL that the operating system passes to a handler registered by Claude Code. The handler most likely isn't registered on her machine yet. In an interactive session, registration happens when you send something, not when the session starts, so opening `claude` and quitting doesn't count.

To fix it on that machine:

1. Start an interactive session by running `claude`.
2. Send any prompt.
3. Exit the session.
4. Click the link again.

On Linux without a desktop environment, there is another possible cause: `xdg-open` may have nothing to dispatch the link to.